After upgrading the Python SDK to 1.0.0, the maintainer of a podcast-research agent can't find the setting that used to shrink long histories from the client side while the tool loop ran.

That setting was the old client-side compaction option of the Claude SDK tool runner (beta), the helper that automates the tool-calling loop. It is gone from Python 1.0.0, and from the TypeScript and Ruby releases that send API version `2026-10-21`. The runner still supports compaction in two ways. Server-side compaction uses the beta `compact-2026-01-12` and a `compact_20260112` edit in `context_management`. Compaction at a chosen moment uses `compact_before_next_turn()` (`anthropic` 1.7.0 and later) or `compactBeforeNextTurn()` (`@anthropic-ai/sdk` 0.127.0 and later), with the beta `compact-2026-09-04`. To use the Python method, the maintainer has to move from 1.0.0 to 1.7.0 or later.